**Broken-looking command output and a declined trust prompt in Claude Code for VS Code**

Persian, Khmer, Lao, Sinhala or Malayalam text may look broken or out of order in the VS Code extension's command output. The cause is Claude Code 2.1.329 (November 19, 2026), which began rendering hidden characters and control sequences, apart from plain colors, as symbols. That version also helped users who declined the trust prompt and want it again: no window reload is needed, because a line above the message box offers Review trust.